A developer who wants to provision a new Prisma Postgres instance, migrate a schema or execute an SQL query can ask for it conversationally in Claude Code. Analyzing data and managing connection strings work the same way, by writing a prompt. The component that makes these requests possible, by connecting Claude Code to Prisma Postgres databases, is the Prisma plugin from the Claude plugin marketplace.